Is your server's Deployment called `cma-onprem` or `cma-server`? On Kubernetes, upgrading self-hosted Claude Managed Agents from 0.15.0 or earlier means recording the answer in the server values file, because `helm upgrade` requires it. The first name calls for `true`, which also means that you write commands with the earlier object names. The second calls for `false`. The setting that holds this value is `earlierNames`, and it stays in the file for the upgrades that come after.